# Glossary: ownership and identity in the Claude Tag API

These entries apply to the Claude Tag API, a beta offered only to Claude Enterprise organizations.

**`slch_` and `slws_` IDs.** The API's own identifiers for a Slack channel and a Slack workspace. One changes in exactly two situations: the resource is removed and set up again, or a channel's record is replaced. Requests with the former ID then get `404`.

**Replacement.** What can happen to a channel's record when a person repeats the channel's setup in claude.ai while read-only mode is off.

**Replaceable channel.** A channel that passes two tests. It began with no settings, as happens with Claude's first use, with adding Claude in Slack, or with a request that sent none. And nobody has stored a setting on it or attached a Claude Tag Bundle to it since. Two values are ignored by the second test: the model that a code channel starts with, and a reply mode that a person picked in Slack, even if reads return that mode.

**Enterprise Grid.** Slack's grouping of several workspaces under one company. The API has no Grid resource and gives the Grid no ID of its own. An active Grid connection still matters for ownership: it makes your organization the owner of each Grid workspace that no other organization has connected.

**Group direct message.** A Slack conversation whose Slack ID is shaped like a channel's. Once Claude is used in one, it is set up like a channel, so it has an ID, appears in lists and can be read. Its object carries no field that labels it; the error message on a rejected change reveals what it is. A setup request can't create one: for a group direct message that isn't set up, the response is `400`.